**Can I list all my user profiles to see which customers Anthropic approved for ZDR?**

*Question:* About forty of our customers applied to Anthropic for zero data retention through enrollment links we sent. I hoped one list call on the Claude API would show who got through, but I see no status.

*Answer:* The user profiles list call doesn't return the approval status. To find out whether Anthropic approved an end customer (one of your customers) for zero data retention (ZDR), retrieve that customer's user profile by its ID, one profile at a time. With the Python SDK:

```python
client = anthropic.Anthropic()

profile = client.user_profiles.retrieve(profile_id)

print(profile.programs)
```

Look in that output for the status of the data retention exemption, which reads `active` for an approved end customer.